Responsible setup grounded in an organization's context and policies, fundraising support running from research through reporting, and relief from the operational work that stretches small teams: these are the three purposes of a release Anthropic made on October 26, 2026. Roughly 30 nonprofits worked with Anthropic to build the skills and connectors in it. The package is named the Claude for Nonprofits plugin.